**A 400 error caused by the API version**

One cause of a 400 from the Claude Compliance API's `GET /v1/compliance/activities` is a version value that is empty or not among the available versions. Omitting the value entirely behaves differently: the activities endpoint falls back to `2023-06-01`. That fallback is not universal, because certain other Compliance API endpoints reject such requests with a 400. Sending an available version in `anthropic-version` on each request avoids both problems.

```
anthropic-version: 2023-06-01
```